**Handoff memo: developer tooling before our Claude Enterprise CMEK setup**

You're taking over developer tooling ahead of the day we add a customer-managed encryption key (CMEK) to Claude Enterprise. Here is what CMEK means for that work.

**Claude Code surfaces.** The CLI will be encrypted with our key, down to message content. The engineers who rely on Claude Code on the web need another surface, because members can't start new web sessions under CMEK even if an owner turns the product on. Claude Code Desktop is off by default. Ask an owner to enable it for local sessions on the Claude Code page under **Organization settings** in claude.ai (claude.ai/admin-settings/claude-code).

**The proxy.** Our machines reach Claude through an LLM proxy, set with a custom `ANTHROPIC_BASE_URL`. With that kind of connection, CMEK doesn't apply to Claude Code's operational telemetry. If we decide to switch the telemetry off, this line does it:

```bash
export DISABLE_TELEMETRY=1
```

**Plugins.** Versions in the Plugins API come under our key. For each version that means the display name, description, version number, release notes, files, and the list of components, such as skills and commands.

**Open item.** Sit down with the team before setup and go through the list of features that turn off or change under CMEK. That list isn't exhaustive. Collect the beta and research preview features that engineers depend on, since those might not be covered by our key and can break in a CMEK organization.